A quality engineer wants to know how thoroughly the version of a drawing gets verified before a request for pricing is put together. The `supplier-quote-request` skill in the Claude for Manufacturing plugin has Claude check the revision in four places:

1. The drawing file itself, read from the title block and not the filename.
2. The document library, using M365 metadata or the library's own record.
3. The ERP item master, at the location that the profile's `### ERP scope` section specifies. That location is never inferred.
4. The revision the current demand was ordered against, found in open purchase orders and sales orders.

The skill's rule is that the library revision must match the item master revision, and it tells Claude to stop when they disagree. The checks exist to keep a supplier from quoting and building to the wrong print.